**What stages does Anthropic's code modernization playbook use to describe how mature a company's modernization practice is?**

Chapter 07 of Anthropic's code modernization playbook, titled "Getting started with code modernization," offers an example modernization maturity model made up of four levels. From lowest to highest, they are Ad hoc, Planned, Systematic and Optimized. The playbook presents the model as an example and says that each level builds on the one before it, so an organization can use the levels to judge where it stands now and to plan a route toward more effective modernization practices. Ad hoc is the starting point and Optimized is the top.